Before each review request in Claude Code, data engineer Hamid copies the current state of his repository into the chat. He would prefer that his saved prompt collect that information itself whenever it runs.

Claude Code slash commands, which are Markdown files containing prompts, can execute bash commands inline to gather context dynamically before Claude processes the command. The command-development skill of Anthropic's plugin-dev plugin recommends this for including git status or environment variables, gathering project or repository state, and building context-aware workflows. One of its patterns lists changed files this way:

```markdown
---
description: Review code changes
allowed-tools: Read, Bash(git:*)
---

Files changed: !`git diff --name-only`
```

For the complete syntax, Hamid should open the bash execution section of the skill's `references/plugin-features-reference.md`. The skill says that reference includes the exact syntax and multiple working examples to avoid execution issues.